Sixty opening messages are too many to send while creating one Claude Managed Agents session, because the cap is 50. Type matters as well as count: the create request takes user messages (`user.message`) and outcome definitions (`user.define_outcome`), and nothing else. Experience with scheduled deployments can mislead here, as a deployment's list of the same name allows `system.message` while a session's does not. These limits belong to the `initial_events` field of the session create request.